**What `errored` means in Claude batch results**

*A few lines in my Message Batches API results say `errored`. I'm new here. Is there a partial reply hiding somewhere, and was I charged for these?*

There is no reply to recover. An `errored` result means the request ran into an error and a message was never created. The cause can be on your side, such as an invalid request, or on the API's side, such as an internal server error. You aren't billed for these requests.

For the details, read `result.error` on that line. It holds the Claude API's standard error shape. With the Python SDK, you can print the error type like this:

```python
client = anthropic.Anthropic()

for result in client.messages.batches.results("msgbatch_01HkcTjaV5uDC8jWR4ZsDV8d"):
    if result.result.type == "errored":
        print(result.custom_id, result.result.error.error.type)
```